A person with both a personal Microsoft account and a work or school account has to pick one, because Claude connects a single Microsoft account at a time. The personal option is offered on the Free, Pro, Max, and Ultra plans, and Team and Enterprise are not on that list. All six plans (Free, Pro, Max, Ultra, Team, and Enterprise) do include the feature itself, which is the Microsoft 365 connector.